# Design note: Claude Code's agent view on a remote machine with a third-party provider

**Context.** Our team runs `claude agents` inside tmux over SSH and reaches models through a gateway. Agent view, in research preview, shows background Claude Code sessions as rows, each with a one-line summary. Three behaviors affect this setup.

**Which row updates are model requests.** Text on an actively working row can change as often as once every 15 seconds. Those changes come from the session's recent output and send nothing to a model. Requests happen at two other moments: when a turn ends, and every few minutes during a long turn, when the summary is rewritten so that it does not go stale. Each is one short request through our normal provider, and billing and data usage terms match those of the session itself.

**Which model writes the summaries.** On a third-party provider or gateway, Claude Code picks the model as follows:

| `ANTHROPIC_DEFAULT_HAIKU_MODEL` | Model used for summaries |
| :- | :- |
| Set | The model it names |
| Unset | The background-task model of the provider: Amazon Bedrock, Google Cloud's Agent Platform, Microsoft Foundry or the gateway |

We set the variable so that the choice is explicit.

**How pull request labels render.** A session that opens a pull request gets a linked label at the right edge of its row, in the form `#1234`, or `!1234` for a GitLab merge request, and the label survives follow-up messages. Claude Code sends the link even when it cannot detect hyperlink support, as happens over SSH or tmux. Anyone who wants plain text there sets `FORCE_HYPERLINK=0`.